A meal-planning app has a helper that picks out the right kitchen tools for Claude to use next. The developer wanted Claude to see a thumbnail of the recipe as well, so the helper's answer began carrying a photo next to its pointers. Since then, every request has failed before Claude replies.

The pointers are `tool_reference` blocks, and the Claude Messages API doesn't allow text, an image or a document beside them in one `tool_result`. Such a request returns a 400 `invalid_request_error` whose message contains `cannot be mixed with other content`.

The repair is to take the photo, and any other block, out of that result's `content`, leaving nothing but the `tool_reference` blocks. Claude doesn't receive what gets removed. If it still needs the thumbnail, the app can return it from a later tool call.